The `thinking` field must be set explicitly for Claude Opus 4.8 to think. The value that turns on adaptive thinking in a Claude API request is:

```text
thinking: {type: "adaptive"}
```

If this is not set, thinking is off for Claude Opus 4.8. Once it is on, the triggering behavior, meaning how often the model thinks, is steerable through guidance in the prompt.